**Q: No "Publish to org" button on my Claude plugin. Why?**

There are two likely causes. Your organization may have publishing turned off, or the plugin may not be one you created. Publishing to the organization's library is a Team and Enterprise feature for plugins you uploaded or created in Customize. Three kinds can't be published:

- plugins that a colleague shared with you
- plugins you installed from a marketplace
- plugins you installed from your organization's library

If the plugin really is your own, check with your organization owner. Publishing is controlled by the Publishing setting on the "Policy" tab of Organization settings > Plugins & skills.